Automatic header handling saves SDK users a step in Claude Managed Agents (beta). The feature requires a beta header, yet application code working with agents, environments, sessions, or vaults through an Anthropic SDK does not supply it by hand. Anything invoked under `client.beta.agents.*`, `client.beta.environments.*`, `client.beta.sessions.*`, or `client.beta.vaults.*` has it set by the SDK itself. The required value that gets applied is `managed-agents-2026-04-01`.